**Is there a "stop run" event to send?**

None of the events that a client sends to a Claude Managed Agents session (beta) ends a workflow run, the execution of an agent-written, multi-agent program. Even `user.interrupt` stops only the agent's turn. A `user.message` can ask the agent to stop its runs, in which case the agent does the stopping. Apart from events, a request can end the session's runs, though it might be rejected with 400 while a run is open: archiving the session.